**Q: Two of our services read the same plugin from the Claude Enterprise Plugins API. One logs `credential_exposure`, the other `credential-exposure`. Which is broken?**

Probably neither. The spelling of `content_scan.reason`, the reason field in a plugin's content scan result, depends on a beta header. A request that sends `anthropic-beta: ce-plugins-2026-09-01` gets values with hyphens in place of underscores, so `credential_exposure` comes back as `credential-exposure`.

The service that logs hyphens may be sending that header without your code asking for it, since some releases of the SDK and the `ant` CLI add it automatically. Compare the releases the two services run. Upgrading to a release that does not send the header changes the values you get, so make any string comparison accept both spellings.